Keeping a coding agent current with web best practices is the job of a plugin that, according to its Claude marketplace listing, has the backing of the Google Chrome team. Its method is to embed current knowledge of the web platform straight into the agent's context. The plugin is named Modern Web Guidance.